A tool result sent back to Claude does not have to be plain text. Image blocks and document blocks can be returned alongside text blocks where the SDK's tool signature accepts content blocks, which makes multimodal results possible. A plain string is the other return form, and it turns into one text content block. These return rules belong to the tool runner, the beta feature of Anthropic's SDKs that automates the tool-use loop.